**"The description is the contract"**

The tool-design reference of the `build-mcp-server` skill (`mcp-server-dev` plugin) calls an MCP tool's description "the contract": the only thing Claude reads before deciding whether to call the tool. It advises writing it like a one-line manpage entry plus disambiguating hints. Its good example says what the tool does, what it returns and what it doesn't do, the last of which prevents wrong-tool calls:

```
search_issues — Search issues by keyword across title and body. Returns up
to `limit` results ranked by recency. Does NOT search comments or PRs —
use search_comments / search_prs for those.
```